When an MCP server produced errors in Claude Code, Anthropic's terminal coding tool, users could get more information about them by running the program with an extra flag. That flag was `--mcp-debug`, and the mode it turned on was called MCP debug mode. Anthropic shipped it in release 0.2.31.